A rule that searches Claude Compliance API chat file metadata for files with Microsoft Purview sensitivity labels has to inspect the entries of `labels`, because checking `type` alone gives wrong results. `found` can come with an empty `labels`, and that combination is the one case that says the file was unlabeled. When `type` holds an unfamiliar value, the answer should be read as unknown. These rules govern the `purview_sensitivity_labels` field.